**"Organizations can curate Claude Code's model list and show contracted prices": audience**

Anthropic's changelog entry titled "Organizations can curate Claude Code's model list and show contracted prices" covers the `modelPicker` setting, which curates the models shown under `/model`, and the `modelPricing` managed setting, which applies contracted rates instead of list price. The entry is filed under the department "IT and admins." Its listed account types are Team, Enterprise, and API.